Merging an approval policy file to a GitHub repository's default branch is the trigger that starts one of the agents in Anthropic's Claude Ship, announced in beta on November 23, 2026. Switching that agent off again is something an Owner can do. The agent that works this way is Claude Approvals, which applies the policy the team has written in the file.